**I archived a dream in Claude Managed Agents expecting that to clear out its memory store too, and thought I could just unarchive it later. What actually happened?**

Both expectations need adjusting. A dream (research preview) is the job that produces a reorganized output memory store, and archiving affects only the dream record. The output store is untouched. You manage it separately through the Memory Stores API, where you can delete or archive it.

Archiving the dream is also one-way, because no unarchive operation exists. The dream drops out of default list responses, but you can still read it by ID. In the Python SDK:

```python
dream = client.beta.dreams.retrieve(dream.id)
```

Setting `include_archived` to `true` on a list request also brings archived dreams into the results.